Before anything gets built, a nonprofit's volunteer coordinator wants to think her project through. She has a loose idea for a shift sign-up app and is unsure how the pieces should fit together. She has seen that the app building platform Lovable is labeled as powered by Claude, and she wonders which part of the product Claude actually helps with.

Lovable's Claude Marketplace listing gives a specific answer: Claude brings reasoning to Lovable's chat mode. Chat mode is the part of Lovable where users plan their projects before creating them. For the coordinator, this means the planning stage is where Claude's reasoning comes in. She would open chat mode, work out the plan for her sign-up app there, and then move on to creating it with Lovable, which builds full-stack apps and websites through conversation.